**A high-level synthesis for 15+ search results**

Once a search across company tools returns 15 results or more, Claude is directed to step back to a high-level view that the user can drill into. The reply gives an overall answer drawn from the most relevant results, lists key findings with the number of sources supporting each, names the top sources, states the total result count across sources, and ends by offering to dig deeper into any specific aspect. This is the large-result-set strategy in knowledge-synthesis, a skill of the enterprise-search plugin in Anthropic's knowledge-work-plugins GitHub repository.